The Felt Maps plugin on the Claude marketplace lists six data source tools: `browse_data_sources`, `browse_data_source_tables`, `inspect_data_source_table_columns`, `get_tabular_data_from_data_source`, `add_data_source_table_to_map` and `create_layer_from_data_source`. They are the last six entries in the tool list of the plugin, whose stated purpose is to map and analyze geospatial data with Felt, an interactive mapping platform.